**So if I haven't talked to counsel yet, the corporate-legal `/written-consent` skill just refuses to do anything for me, right?**

No, the block is narrower than that. For a user whose role is set to Non-lawyer, the `/written-consent` skill in Anthropic's claude-for-legal corporate-legal plugin withholds one thing at its Step 4.5 gate: the final, signatory-ready consent. Claude is told not to produce that version until the user gives an explicit yes that an attorney has reviewed it. Three kinds of work remain allowed without that confirmation: research, format extraction, and a version marked DRAFT for attorney review.